A confident deadline for an obscure court is a warning sign: the table of jurisdiction rules behind it should be considered stale until shown otherwise. The expected result for a court missing from that table is a deadline flagged with `confidence: low` together with `needs_verification: true`, and a silent default is never acceptable. The README states the principle as "An unknown court is not a default," and it binds the deadline mapper in `docket-watcher`, a Claude Managed Agent template in Anthropic's anthropics/claude-for-legal repository.